An error event with an empty `workflow_run_id` on a Claude Managed Agents (beta) session stream means that no workflow run was created. The empty value is `null`, which the Python SDK shows as `None`, Ruby as `nil`, Java as `Optional.empty()` and Go as `""`. The event in question is `workflow_run.error`, sent for agents with dynamic workflows enabled when the server refuses a start or a run hits an error. It also includes an `error` field. For a run that finishes in error, this event comes first and `workflow_run.status_ended` follows, with an identical error.